**Q: Two headaches in Claude Desktop's Code tab: one session is stuck because its folder is gone, and a session link just says "session not found". Are both lost?**

Neither has to be. Claude Desktop v1.18286.0 (2026-07-02) added a recovery option in the Code tab for each case. For a session whose working folder was missing, it added "Choose folder": the conversation forked into the folder you picked, and the stuck session was archived. Your work therefore continues in the fork, not in the original session. For the link, the release added a "Switch organization" option on the "session not found" page, which let you reopen the session link under the right organization.